**Q: I'm building my first analysis tool on Claude. Should the model fetch the numbers and do the math itself? What does the Kepler team advise?**

The Kepler team advises against it. Its best practice "Give Claude the right job," published in Anthropic's April 30, 2026 article on the company, splits the work three ways. Retrieval belongs to a query engine, computation belongs to a formula engine, and Claude should be asked to interpret, decompose or reason. Kepler Finance, the team's research platform for financial analysts, is built this way. Claude Opus 4.7 handles decomposing intent, resolving ambiguity and producing structured execution plans, while Kepler's retrieval layer pulls figures from verified SEC filings and computes the result.